Finishing the **Connect workload** wizard in the Claude Console leaves one manual step for an Azure managed identity that will call the Claude API. An issuer built from the **Microsoft Entra** tile starts with `max_jwt_lifetime_seconds` at `7500`, a number you cannot alter while the wizard runs, and managed identity tokens last up to 24 hours. The value has to become `86400`, which also lengthens the time a leaked token remains exchangeable. Update it with the Admin API or on the Workload identity page's **Issuers** tab.